# Checklist: environment variables to audit before using Code Mode

Run through this list when Claude Code starts without Code Mode, the experimental, off-by-default feature in which Claude writes JavaScript that makes tool calls.

**No message about Code Mode at all**

- [ ] `claude --version` shows v2.1.323 or later. Update if it doesn't.
- [ ] `CLAUDE_CODE_EXPERIMENTAL_CODE_MODE` equals `1` in the shell or in user settings.
- [ ] No `0` for that variable remains in the shell, user settings, or a `--settings` file.

```bash
export CLAUDE_CODE_EXPERIMENTAL_CODE_MODE=1
```

**The message says `it needs settings that Claude Code downloads from Anthropic`**

- [ ] Update Claude Code to meet Code Mode's telemetry settings requirement, or keep your version and unset whichever variable turns off feature-flag fetching. `DISABLE_TELEMETRY` is one such variable.

```bash
unset DISABLE_TELEMETRY
```

**The message says `OpenTelemetry tracing is on`**

- [ ] Decide whether you need traces. If you do, update to meet the telemetry settings requirement. If you can work without them, stay on your version and unset three variables:

```bash
unset CLAUDE_CODE_ENHANCED_TELEMETRY_BETA
unset ENABLE_ENHANCED_TELEMETRY_BETA
unset ENABLE_BETA_TRACING_DETAILED
```

**The message says `OpenTelemetry is on`**

- [ ] Keeping events and metrics requires updating and meeting the same requirement. If you can do without OpenTelemetry export, your current version needs two variables unset:

```bash
unset CLAUDE_CODE_ENABLE_TELEMETRY
unset ENABLE_BETA_TRACING_DETAILED
```

**Last step**

- [ ] Start a new Claude Code session, and run `/status` to read the reason if Code Mode is still unavailable.